**Q: We're comparing models for a research product. What reasons did You.com give for picking Claude?**

You.com selected Claude as a key AI model for its platform for three reasons, according to Anthropic's customer story on the company: advanced reasoning, the ability to handle complex tasks, and a natural tone. You.com also found Claude well-suited to productivity applications and to deep research scenarios that require analyzing large amounts of information. These are You.com's own findings, and the story does not tie them to a particular Claude model version. Claude was one of several models on the platform, which offered all-in-one access to the latest large language models.